**Q: I reloaded my VS Code window mid-task and Claude just kept going without a prompt from me. Is that intended? I'd rather it paused.**

That's the default. When a reload interrupted Claude within the last hour, the Claude Code VS Code extension has Claude continue the step that was cut off. There are exceptions in which Claude waits for you instead, for example when another Claude Code process has the same session open.

To get the pause you prefer, uncheck the `continueAfterReload` setting. With it unchecked, Claude waits for you after a reload instead of picking up the interrupted step.